The Amazon Redshift Data API has per-action rate limits, expressed in TPS (transactions per second), that are non-adjustable. The redshift-api skill reference in Anthropic's claude-tag-plugins repository gives `DescribeStatement` 100, `ExecuteStatement` 30, `GetStatementResult` 20 and `BatchExecuteStatement` 20. All other actions, a group that includes `CancelStatement`, `ListStatements` and the catalog actions such as `ListTables`, are limited to 3.